**Handoff Memo: From the Platform Team to the Application Team**

Your Claude Managed Agents setup is now defined with the Anthropic Terraform provider, which is in beta. The provider manages Claude Platform resources as code, so a request to change them follows our usual infrastructure path: review, then plan, then apply.

**The organization is pinned.** Our provider block reads:

```hcl
provider "anthropic" {
  organization_id = var.organization_id
}
```

Each plan confirms that the credentials in use belong to that one organization. Credentials from any other organization make the plan refuse to go on.

**Where your agent's tools run.** The `anthropic_beta_environment` resource defines an isolated cloud container through `name`, `description` and `config`:

```hcl
resource "anthropic_beta_environment" "sandbox" {
  name        = "app-sandbox"
  description = "Cloud sandbox for the application team's agent."

  config = {
    cloud = {
      networking = {
        limited = {
          allow_package_managers = true
        }
      }
    }
  }
}
```

Networking is limited with package managers allowed. In practice the container can reach package registries and code hosts only, so don't expect it to contact other destinations.

**What you need from us to start a session.** A Managed Agents session requires two identifiers, one for the agent and one for the environment. Our agent is an `anthropic_beta_agent` resource labeled `assistant`, and the configuration publishes both IDs as outputs:

```hcl
output "agent_id" {
  value = anthropic_beta_agent.assistant.id
}

output "environment_id" {
  value = anthropic_beta_environment.sandbox.id
}
```

Use the values of `agent_id` and `environment_id` for your sessions, and send configuration changes to us for review.